A dashboard at a crossword puzzle app shows everything in the team's Anthropic audit stream, and the developer has been scrolling through admin actions and API events by hand to spot the rows where an Anthropic employee looked at a prompt. No manual sorting is needed. Access Transparency, available to eligible Claude Platform customers, records each human view of covered content by Anthropic personnel. Those records reach the Compliance API Activity Feed under their own activity type, `anthropic_access`, so the feed can be narrowed on the server side. The developer sends a GET request to `https://api.anthropic.com/v1/compliance/activities` and adds the query parameter `activity_types[]=anthropic_access`. Only Access Transparency events come back. The dashboard's panel of Anthropic staff views can then call that filtered URL directly, provided the Compliance API is on for the organization.